Y-axis ticks on the Summary chart, part of the claude-api skill's full eval report viewer, are one of the things to inspect before `report.html` is handed over. Each tick ought to be a brief number that can be read at a glance. A value printed with a long run of decimals, for example `6.838607594936709`, indicates that a formatter is missing. This check belongs to the full viewer built by `build-report.mjs`.